**Re-ranking on the INC-2023-Q4-011 query**

Re-ranking with Claude, which reorders merged search results by relevance, is tested in the Claude Academy course "Claude with Amazon Bedrock" with the query "What did the eng team do with INC-2023-Q4-011?". Hybrid search alone (vector plus BM25) might return the cybersecurity section first. With re-ranking, Claude can identify that a question about the engineering team should prioritize the software engineering section over sections that merely mention the incident.